**Q: Once I've picked a connector during plugin customization, what's left for Claude to do?**

Two steps remain in the MCP workflow of the cowork-plugin-customizer skill, which is in Anthropic's anthropics/knowledge-work-plugins repository. Step 5, "Connect if needed", tells Claude to call `suggest_connectors` if the chosen MCP isn't connected. That tool displays Connect buttons that let you install or connect it. Step 6, "Update MCP config", tells Claude to add the server to the plugin's MCP configuration using the `url` from the results of `search_mcp_registry`, the tool that searches the MCP directory.